**Q: After a dropped connection I just read the last idle event to see which calls need answers. That should be enough with async tools too, shouldn't it?**

No, that shortcut can miss calls. In a Claude Managed Agents session with async tools (beta, header `managed-agents-2026-04-01`), a call can be waiting on your client while its thread is `running`. The latest idle event therefore might not list it.

When you reconnect, don't skip the calls in the event history. Go through them to work out which ones still need a result or a confirmation from you. A custom tool call made after the thread last went idle is the kind of call that the history shows and the old idle event leaves out.